Three weeks into a new job, a software architect inherits an old C program that nobody on staff fully understands. Management wants it rewritten in Java, and she has to decide what the first step should be.

A sample scenario in Anthropic's Code Modernization Playbook shows one order of work. In it, an unnamed insurance company used Claude Code to migrate its C-based claims processing system to Java. The team began by having Claude analyze the existing architecture. Claude created detailed diagrams, and those diagrams revealed hidden dependencies and business logic.

The scenario illustrates language migration, which the playbook describes as preserving business logic while gaining modern language benefits. To follow the same sequence, the architect would have the existing architecture analyzed and diagrammed first, and turn to the Java translation afterward.